**Someone told me the Engineering plugin's `/standup` can point out chat threads that are waiting on me. Correct?**

That's correct, provided a chat connector is available. Under that condition, the `/standup` skill in Anthropic's `knowledge-work-plugins` repository tells Claude to flag threads that need your response. It pairs this with a second instruction, which is to scan chat for relevant discussions and decisions. Chat is one of four tool types the skill can draw on, along with source control, a project tracker and CI/CD. If chat isn't connected, those two steps don't apply, although the skill still works from your own description of your day.